**An approved-models list with no usable default**

A platform lead at a university research lab wrote a short list of approved models and required exact matches against it. The next morning a graduate student starts Claude Code on the Default model option and sees it exit:

```text
Claude Code can't start: your organization allows only the models listed in "availableModels", and none of them can be used as the default model (claude-opus-5-5 isn't listed). Ask your administrator to update "availableModels".
```

This wording points to the organization's managed settings. They contain an `availableModels` list with `availableModelsMatch` set to `"exact"`, the list omits the model that the Default option resolves to, and no listed model can serve as the default. Claude Code exits instead of running a blocked model. The student forwards the message, since personal settings files can't widen a managed list, and the lead adds a model that users can run to `availableModels`.